**Troubleshooting workload authorization grants for self-hosted Claude Managed Agents**

A workload authorization grant is the JWT that a self-hosted Claude Managed Agents deployment signs and exchanges at an OAuth authorization server for an MCP server access token. These entries list requirements to compare against your configuration.

**A tool ran twice for one call.** Look at what the MCP server returns after a tool has started. At that stage a failure must be reported as a tool error, or the deployment can resend the request. The `401` for a missing or invalid token and the `403` for a missing scope belong before the tool starts.

**You suspect the authorization server's metadata.** It must be RFC 8414 or OpenID Connect metadata served with no redirect. Confirm that `issuer` is exact, that `grant_types_supported` lists the grant type, and that `token_endpoint` uses `https` and has no query. A private-address token endpoint must be on the same host as the issuer URL.

**You suspect the MCP server's metadata.** RFC 9728 metadata must be served without redirects at the well-known address and at any `resource_metadata` address in the `401`. Compare `resource` with the URL that agents call, and look for the authorization server's exact issuer URL in `authorization_servers`.

**The deployment has a new key set.** The authorization server trusts the deployment's issuer URL and the key set at its `jwks_uri`, both obtained from the operator. A fetched copy may be kept no longer than 5 minutes. A pasted copy must be swapped at once for the whole new set, and any registered client needs the new set too.